**`bundles.domains.list` for Claude Tag (Anthropic TypeScript SDK, beta)**

`client.beta.organization.claudeTag.bundles.domains.list` lists the domains of one Claude Tag bundle. You name the bundle with `bundleID` as the first argument and pass a parameters object second. This beta method calls GET /v1/organizations/claude_tag/bundles/{bundle_id}/domains and returns a `BetaClaudeTagBundleDomainsPageCursor`, not an individual `BetaClaudeTagBundleDomain`.

```ts
// GET /v1/organizations/claude_tag/bundles/{bundle_id}/domains
// -> BetaClaudeTagBundleDomainsPageCursor
client.beta.organization.claudeTag.bundles.domains.list(bundleID, { ...params })
```